**Q: When the estate brief in Claude for Financial Advisors lists how an account is titled, can Claude just work it out from the account name? "Smith Family Trust Acct" seems obvious enough.**

No. Step 4 of the estate-and-tax-brief skill in Anthropic's Claude for Financial Advisors plugin, headed "The Accounts — What They Actually Show", pulls the household's actual titling (how each account is registered) and beneficiary data from the custodian, portfolio and alts (alternative investment) platforms. The skill counts a titling or beneficiary as actual only when a system returned it or the advisor supplied it. It tells Claude never to infer the value from the account type, the account's name, the estate plan's intent or another account, so a trust-sounding name establishes nothing.